**Q: Several of my MCP servers failed when Claude Code started. Do I have to retry them one by one?**

No. Claude Code 2.1.284 added a single command for this in the interactive terminal:

```
/mcp reconnect all
```

It retries, at once, every MCP server that failed to connect or that needs authentication. Both groups are covered, so a server that failed its connection and a server waiting on authentication are retried by the same command. The release notes describe `/mcp reconnect all` as an addition to the interactive terminal, so type it in a terminal session of Claude Code running version 2.1.284 or later.